**Where in the Python SDK do I find the calls for Managed Agents sandboxes? I looked at the top level of the client and came up empty.**

Look under `beta`. Cloud environments are part of the Claude Managed Agents beta, so the Python methods sit in two beta namespaces: `client.beta.environments` for the sandbox configuration and `client.beta.sessions` for the sessions that use it.

```python
environment = client.beta.environments.create(
    name="python-dev",
    config={
        "type": "cloud",
        "networking": {"type": "limited", "allow_package_managers": True},
    },
)
```

The beta header for the feature is `managed-agents-2026-04-01`. Three platforms offer it, each with beta status: the Claude API, Claude Platform on AWS, and Claude Models on Google Cloud (Anthropic managed).